Two PEM-encoded files and a key with no passphrase are what you prepare if you issue the server certificate for an MCP tunnel in Claude Enterprise yourself. If your usual process protects keys with a passphrase, that key doesn't qualify as it stands. The requirement exists only for server certificates that you issue, and the file names are fixed as `tls.crt` and `tls.key`.